Shoppers with accounts at retailers such as Amazon, Walmart and Target can choose to share their purchase history with a brand. What reaches the brand is verified purchase history, and it covers what consumers have decided to share. The service that makes this connection between consumers' retailer accounts and brands is Subtotal, whose Claude marketplace plugin is called Subtotal: For Brands.